An integration engineer is writing a typed HTTP wrapper for her bank's internal tooling. For each Claude API call she records which request headers it defines and whether her wrapper should mark them required. She has reached the call that lists the organization's Workspaces.

List Workspaces, `GET /v1/organizations/workspaces` in the beta organization API, defines two headers, and both are optional. `anthropic-version` is a string. `anthropic-beta` is an array of AnthropicBeta values. In her wrapper, the first becomes an optional string field and the second an optional list.

A typical request sets the version header and passes the API key as a bearer token in `Authorization`, with no `anthropic-beta` header:

```bash
curl https://api.anthropic.com/v1/organizations/workspaces \
    -H 'anthropic-version: 2026-10-21' \
    -H "Authorization: Bearer $ANTHROPIC_API_KEY"
```

Filters such as `limit` and `include_archived` are query parameters, not headers.